**Two admin jobs touch the same plugin's access at once. What happens?**

*We have an onboarding job and a cleanup job that might both write installation settings for one plugin. Will the server cope?*

The Claude Enterprise Plugins API handles simultaneous installation-setting writes for a single plugin one after another. It can answer some of them with `503` instead of applying them, and that response carries the header `x-should-retry: true`.

Coordinate the jobs so that a given plugin's writes go out one at a time. When a write does come back with this `503`, repeating it is safe: pause for a second or two, then send the same request again.